**Agent view (Claude Code)**

Agent view is a screen in Claude Code for working with background sessions, which are sessions that keep running without a terminal attached. From agent view you start background sessions and see which of them need your input. Open it with this command:

```
claude agents
```

Agent view is in research preview.